**Q: We run an agent on the Claude API that works through very long conversations, and sometimes it needs a new tool late in the run. Where do I put the definition, and why would I do it that way?**

Put it in a `tool_addition` block inside a mid-conversation system message, which is a system message added partway through the conversation. That block can carry the tool's full definition. According to Anthropic, this lets a long-running agent keep the savings from everything already cached, since the new definition arrives without invalidating the prompt cache. Anthropic announced the capability on September 22, 2026, as a beta on the Claude API, used with the `inline-tools-2026-09-15` header.